**`BetaContextManagementCapability`**

`BetaContextManagementCapability` holds context management capability details for a model in the Claude platform's beta Models API. It has an overall `supported` boolean and three strategy entries: `clear_thinking_20251015`, `clear_tool_uses_20250919` and `compact_20260112`. Each strategy entry is either null or a `BetaCapabilitySupport`, an object whose one `supported` boolean says whether the model supports that strategy.

```json
{
  "clear_thinking_20251015": {"supported": true},
  "clear_tool_uses_20250919": {"supported": true},
  "compact_20260112": null,
  "supported": true
}
```